**Annotated script: a first check when the Anthropic Python SDK seems out of date**

Suppose a colleague has just upgraded the `anthropic` package to the latest release, yet a feature they were waiting for is nowhere to be found. Before digging into application code, have them run this short script with the same Python environment as the application.

```python
import anthropic
from anthropic import Anthropic

print(anthropic.__version__)  # (1)

client = Anthropic()  # (2)

message = client.messages.create(  # (3)
    max_tokens=1024,
    messages=[{"role": "user", "content": "Hello, Claude"}],
    model="claude-opus-5-6",
)

for block in message.content:
    if block.type == "text":
        print(block.text)
```

(1) This line reveals the SDK version in use at runtime. When new features fail to show up after an upgrade, the probable reason is that the environment is still on an older version, and an unexpectedly low number here confirms it.

(2) The client reads its key from the `ANTHROPIC_API_KEY` environment variable by default, so no argument is needed.

(3) Nothing in this call names an API version, but the request has one, as every Claude API request does. It follows from the major version printed in step (1): the SDK uses the API version that was current when that major version was released. A stale environment left on an earlier major version is therefore also sending requests with that major version's API version.

The library itself lives in the GitHub repository `anthropics/anthropic-sdk-python`, at https://github.com/anthropics/anthropic-sdk-python.